**Before my Python app switches on adaptive thinking, it should confirm that the configured Claude model has it. What does that check look like?**

Retrieve the model from the Models API, confirm that `capabilities` is present, and then read the flag at the end of the thinking path:

```python
m = client.models.retrieve("claude-opus-4-8")
adaptive_ok = False
if caps := m.capabilities:
    adaptive_ok = caps.thinking.types.adaptive.supported
```

The `if caps := m.capabilities:` line assigns and tests in one step. It's needed because `capabilities` is either a typed object or `None`, and with `None` the block is skipped. The answer itself sits in `.supported` at the leaf, under `thinking.types.adaptive`. For Claude Opus 4.8 that value is true.